**Guarding batch or destructive operations in an Agent Skill**

Operations that run in batches or that are destructive call for a check before anything is carried out. A skill can arrange this by having the agent write its intended actions as a structured intermediate plan, such as a JSON file, and compare that plan with a source of truth. Only once the comparison succeeds does the agent act. Authors of Agent Skills call this sequence plan-validate-execute.